# How to write `modelPreferences` for an MCP sampling request

A Model Context Protocol (MCP) server that sends `sampling/createMessage` can describe the model it would like through a `ModelPreferences` object in the request's `modelPreferences` parameter. The object exists because models trade qualities against each other: some are faster but less capable, and others are more capable but more expensive. These steps follow schema version 2026-07-28, in which `ModelPreferences` and `ModelHint` are deprecated (SEP-2577) and remain in the specification for at least twelve months.

1. **Choose which fields to fill.** There are four, and each is optional: `hints`, `costPriority`, `speedPriority` and `intelligencePriority`.
2. **List the hints.** `hints` is an array of `ModelHint` objects. A `ModelHint` declares one field, an optional string called `name`, which hints at a model name. The specification currently leaves any other key unspecified, so its meaning is up to the client.
3. **Rate cost.** A `costPriority` of 0 says cost is not important, and 1 says it is the most important factor.
4. **Rate speed.** `speedPriority` uses the same scale for sampling speed, meaning latency.
5. **Rate capability.** `intelligencePriority` applies the scale to intelligence and capabilities.

A finished object that uses all four fields looks like this:

```json
{
  "hints": [
    { "name": "claude-3-sonnet" },
    { "name": "claude" }
  ],
  "costPriority": 0.3,
  "speedPriority": 0.8,
  "intelligencePriority": 0.5
}
```

This server names `claude-3-sonnet` first and the broader `claude` second. Among the numbers, speed ranks highest at 0.8, intelligence follows at 0.5, and cost matters least at 0.3. The client may still ignore the whole object.